**Invite link joins and an existing personal Claude account**

An invite link can be used by someone who already has a personal Claude account on the same email address. When joining the Team or Enterprise organization, that person has two options: keep both accounts, or close the personal one. Keeping both is not possible if the organization has claimed their account.